Consider a sandbox script that reads and deletes session resources with a key from the session's organization. In Claude Managed Agents (beta header `managed-agents-2026-04-01`), the `limited` cloud sandbox errors leave those requests alone. Two other session calls are different: in stages from December 14, 2026 they return 400 with that key, and 400 or 403 if another organization owns the key. They are the call that adds a file to a session and the call that rotates a repository's token.